More than 300,000 AI agents had been deployed, in total, by teams working on one agent platform, according to an Anthropic customer case study. The companies given as examples of where those teams work are Datadog, Vanta and 1Password. The platform in question is Dust, a European startup whose workspace lets teams build, deploy and manage model-agnostic agents.